**Stop conditions that can leave a progress update last**

`max_tokens`, `model_context_window_exceeded` and `stop_sequence` can each end a Claude API response shortly after a tool call or tool result. On models that write progress updates (beta) as `thinking` blocks, such as Claude Mythos 5.2, the final block can then be an update that takes the place of the work left unfinished. A response with Resumable Messages turned on does not get that block.